For a targeted compliance review of chats, Anthropic's Compliance API provides a filterable listing of chat metadata. The listing is sorted from earliest to latest by the `order_by` key, and id serves as the tie-breaker between chats that share the same value. This is the operation named "List chats", found at:

```http
GET /v1/compliance/apps/chats
```